**Q: I build test suites for a living, and I was skimming the Code w/ Claude Tokyo listings. My impression is that the eval system in the "evals-for-taste" session stayed a simple check that ran whenever the model changed. Have I got that right?**

No, it grew past that. The description of the session at claude.com/code-with-claude/session/tyo-ext-evals-for-taste says the rubric-driven, replayable eval system, a repeatable way of scoring model output against set criteria, evolved into a development flywheel. A flywheel here means a loop that keeps driving further development work. What powered it, by the description's account, was feedback from unhappy users. Its exact wording is "Evolved into dev flywheel powered by real user dissatisfaction signals."